"Deposit not in processor data" marks a bank deposit that the accounting ledger shows but that has no settlement from a payment processor. The reverse case, where a processor such as Stripe or PayPal reports a settlement and the ledger has no deposit for it, is marked "missing in the ledger." Both flags are defined by month-end-prep, the reconciliation skill in Anthropic's small-business plugin.